**Research in the merged Cowork and chat experience**

Research can be started in two ways in the new Claude experience that merges Claude Cowork and chat. One is to type this command:

```
/deep-research
```

The other is to click the "+" button below the chat input and then choose "Research." These steps apply on Pro, Max, and Ultra plans once the staged rollout has reached the account, and on Team and Enterprise plans where Chat and Cowork unified is turned on.